**Legacy ZDR organizations: two ways to get ready for Claude Fable 5.2**

A Legacy ZDR arrangement (legacy zero data retention) covers Claude Opus 5 and Claude Opus 4.8, since both models are available under it. Claude Fable 5.2 requires 30-day data retention and isn't offered under Legacy ZDR unless Anthropic expressly authorizes it. An organization with this arrangement therefore has a step that precedes all other migration work. It either enables 30-day retention for the workspace or confirms eligibility with its Anthropic account team.